**Monday's run and Friday's run may see different keys**

Between two runs of a tagging script, a project tag key's value list can stop coming back from the Claude Admin API (project tags beta). One cause is an organization owner switching the key in claude.ai from **Predefined values only** to **Any value**. The list still exists, and its archived values are refused as before. Since owners can flip this setting whenever they like, a script should not carry `allow_any_value` over from an earlier run.